During long migration jobs, Hana notices that the early part of her agent's conversation gets replaced by a summary. She likes to reread the original exchanges when writing up how a migration went, and she has been trying to copy them out on a timer before they get condensed.

What she sees is compaction in the Claude Agent SDK: as the conversation approaches the auto-compact window, the SDK summarizes older history to free space. The `PreCompact` hook is a callback that fires before context compaction, and its common use is archiving the full transcript before it is summarized. Hana can write the transcript to her own storage from that callback and drop the timer. The hook receives a `trigger` field whose value is `manual` or `auto`. `PreCompact` is supported in both the Python and TypeScript SDKs.